A script that adds `group_by[]=product` or a filter like `filter[]=product:chat` to every Claude Enterprise analytics request will have some of its requests rejected. Those parameters are valid on the beta Get Skill Usage endpoint, where they split or narrow results by Claude product. The projects endpoint, `/apps/chat/projects`, has no product dimension and refuses a `product` entry in either parameter, so the script must leave it off those calls.